**Checklist for opening a session against an MCP-enabled Managed Agent, Java?**

Call `client.beta().sessions().create(...)` from the Anthropic Java SDK (beta namespace) and set four things on the `SessionCreateParams` builder:

```java
var session = client.beta().sessions().create(SessionCreateParams.builder()
    .agent(BetaManagedAgentsAgentParams.builder()
        .id(agent.id())
        .version(agent.version())
        .build())
    .environmentId(environment.id())
    .asyncTools(BetaManagedAgentsSessionAsyncToolsEnabledParams.builder().build())
    .addVaultId(vault.id())
    .build());
```

The `.agent(...)` call identifies an existing agent by both its ID and its version. Next, `.environmentId(...)` points to the environment. The `.asyncTools(...)` call takes a `BetaManagedAgentsSessionAsyncToolsEnabledParams` built with no further settings. Last, `.addVaultId(...)` attaches the vault, the store that holds credentials for the MCP server URLs the agent declares. Create the agent beforehand during setup, not in the request path.